A backend developer on a Mac asks Claude to open a terminal tab and start her test watcher, as it did last month. Claude doesn't open the tab, yet it can still read the output in a tab she opened herself.

Her company runs a third-party (3P) deployment, and Claude Desktop v4.23118.0 (2026-11-05) changed local Code sessions on macOS and Linux. The change applies where the organization's configuration sets `allowedWorkspaceFolders`, or leaves `coworkEgressAllowedHosts` unset or without `*`. Under either condition, Claude can still read Terminal panel tabs but no longer opens them or types in them. Her own use of the panel is unchanged, so she can start the watcher in a tab herself and let Claude read what it prints.